A team weighing how to talk to Claude from a Rust codebase should know two things about the option Anthropic provides. First, it works asynchronously and gives a type to each request sent and each response received. Second, its interface is not yet settled: releases numbered below 1.0 can break existing code even when only the minor version changes, because the library is in beta. That library is the Anthropic Rust SDK, which a project depends on as the `anthropic` crate to call the Claude API.